# Decision guide: can an MCP tunnel still go back to its old CA?

A Claude Enterprise MCP tunnel deployed with your own certificate authority (CA) and its key can return to the previous CA partway through a replacement, within limits. Answer these questions in order.

**1. Has the old CA been revoked?** Going back works only while the old CA is active.

**2. Does it have more than 90 days left?** The tunnel's setup component gives each server certificate a 90-day life and rejects a CA that expires sooner. The same limit is why a self-supplied CA must be replaced more than 90 days before its expiry date.

**3. Is the install on Helm?** Don't count on `helm rollback`. Running setup against the new CA puts the new certificate in service, and a rollback leaves that in place. Set `certificates.caSecret` to the old Secret's name and run setup again at your recorded chart version and digest:

```bash
helm upgrade mcp-tunnel \
  oci://us-docker.pkg.dev/anthropic-public-registry/charts/tunnel:<chart-version>@<chart-digest> \
  -n mcp-tunnel \
  -f values.yaml \
  --set setup.force=true
```

Argo CD users run one full sync with `setup.skip: false` and then restore `true`. Next, repeat the certificate check and the proxy restart against the old `ca.crt`. Substitute your install's name if it isn't `mcp-tunnel`.

**4. Is it on Docker Compose?** Install the saved old `ca.crt` and `ca.key` into `data/own-ca/`, rerun setup, repeat the certificate check, and copy the resulting certificate to each added host.

**5. What gets revoked afterward?** On both platforms, complete the return before anyone revokes the new CA, and leave the old CA alone. Finally, revoke the unused certificate. On Helm, also delete the new CA's Secret.